**What permission attaches one workspace to a telemetry destination on Claude Platform on AWS, and does it work for exclusion lists?**

It depends on how the destination's **Workspaces** option is set.

When the option is **Selected**, two IAM actions change membership for the workspace in the route. `AddTelemetryDestinationWorkspace` authorizes the `POST`, and `RemoveTelemetryDestinationWorkspace` authorizes the `DELETE`:

```text
POST   /v1/organizations/telemetry_destinations/{id}/workspaces/{workspace_id}
DELETE /v1/organizations/telemetry_destinations/{id}/workspaces/{workspace_id}
```

Those two actions apply only to **Selected** destinations. To edit an **All except** list, the principal needs `UpdateAccountTelemetryDestination`, which authorizes `POST /v1/organizations/telemetry_destinations/{id}`. That update action is account-scoped and uses `Resource: "*"`.